`gs://YOUR_BUCKET/review-cases/` is the location where Safety Cases arrive for platforms using Enterprise Frontier Safeguards (EFS, beta) on Claude Models on Google Cloud (Google managed). A Safety Case appears there when automated review finds possible misuse. The path contains no organization ID. Each case is identified by a UUID that doesn't begin with `rvc_`. Both details differ from the EFS pages written for Claude Platform.